**Refusals and errors with async tools**

A model refusal or an error can stop the agent in a Claude Managed Agents (beta) session without closing its scripts. With async tools enabled, the agent makes its tool calls from short scripts that it writes, and these can remain open after the agent has stopped. Open scripts can hold the session in the `running` status. A client needs to handle this failure case.